The database schema for an admin portal at a book publisher has one row per company, with a single Claude Enterprise organization attached to it. Then the developer learns that the children's imprint and the academic imprint each have an organization of their own, and the schema has no way to connect them.

Claude Enterprise already has a structure for this case. A Claude Enterprise organization normally belongs to a parent organization, and one parent can hold several linked organizations. The portal should store the parent as its own record, with each imprint's organization as a linked organization beneath it.

The hierarchy also affects credentials. Most scopes on an Enterprise Admin API key act only on the organization where the key was created, while groups belong to the parent organization and are shared by its linked organizations.